Claude Academy's Meridian eval demo, recorded in August 2026, extracted a top risk from a fictional engineering consultancy's project reports. The first run of its LLM judge, a second model that grades answers, took only the 10 missing-risk cases, meaning reports with no risk section. Across three models that came to 30 answers, and the judge agreed with the code grader on all 30. Claude Haiku 4.5 had 5 correct and 5 incorrect, while Claude Sonnet 5 and Claude Opus 5 each had 10 correct. Results will differ on newer models.